The Sentry CLI plugin in the Claude marketplace contains a single skill, which is named `sentry-cli`. Its listing describes this skill as a "Guide for using the Sentry CLI to interact with Sentry from the command line." CLI is short for command-line interface. No other item appears under the plugin's "What's included" heading.